Claude Design systems and projects move in migrations from a personal Claude account to a Team or Enterprise organization made since August 14, 2026. Migrations before that date left them behind. The organization's setting matters too. If Claude Design is turned off for the organization, the systems and projects don't move. If it simply hasn't been turned on yet, they do move and become visible once Claude Design is enabled.